**Watching requirements change with the goal**

To see how a larger or smaller fundraising target alters what a campaign must secure, a Claude app user drags the goal and every donation tier rebuilds. The figures on display per tier are the gift range, how many gifts are needed there, and how many qualified prospects those gifts realistically call for. The control that does this is the campaign-goal slider, positioned above the interactive gift pyramid that Claude draws inline.